**Making history edits break the build**

Compaction, tools added partway through, changed instructions, model switches and resumed sessions run code that ordinary back-and-forth turns don't touch, so a test suite for Claude API preserved thinking (on `claude-opus-5-6`, for instance) has to exercise them. To have any edit your code makes before a thinking block surface as a failed build, each request in those real sessions should be rejected with the prefix check's 400 error when a block is invalid. Two things on every request achieve that: the `anthropic-beta: thinking-binding-controls-2026-08-01` header and `thinking.block_binding.prefix_mismatch_behavior` set to `"error"`.